A running club's treasurer has a race entry form in which typing is only part of the job. It has a box to tick, a set of round buttons for distance, and a list of shirt sizes. She wants to know how Claude learns which answers each one accepts.

In Anthropic's anthropics/skills repository, the pdf skill includes `extract_form_field_info.py`, which writes a JSON list of a PDF's fillable fields and records the permitted values by field type. A checkbox has `checked_value` and `unchecked_value`, the values that check and uncheck it. A radio group has a `radio_options` list, in which each option has a `value` and a `rect`, the bounding box of its button. A multiple choice field has a `choice_options` list, with entries shaped like this:

```
{
  "value": (set the field to this value to select this option),
  "text": (display text of the option)
}
```

Setting a field to an option's `value` selects that option.